**Decision guide: picking a Zoom OAuth flow**

The Zoom plugin, a partner-built Claude plugin in Anthropic's knowledge-work-plugins repository, includes an OAuth flows guide (`oauth-flows.md`) covering the four OAuth 2.0 flows that Zoom supports. Three questions narrow the choice.

**1. What are you building?** The guide pairs each flow with one use case:

- Backend automation calls for Server-to-Server (S2S) OAuth.
- SaaS apps call for User OAuth.
- TV and kiosk apps call for Device Flow.
- Chat bots call for the Chatbot flow, also named Client Authorization.

**2. Will a person take part in authorization?** S2S OAuth and the Chatbot flow need no user interaction. User OAuth needs the user to act in a browser. Device Flow also needs the user, who acts on a separate device from the one running the app.

**3. How far does access reach?** According to the guide, S2S OAuth and the Chatbot flow give account-wide access, whereas User OAuth and Device Flow give per-user access. The two flows that involve a person are therefore the two whose access is per user.

Once the flow is settled, the grant type follows. The grant type is the value that the app sends as `grant_type` when it requests a token:

| Flow | Grant type |
|---|---|
| S2S OAuth | `account_credentials` |
| User OAuth | `authorization_code` |
| Device Flow | `device_code` |
| Chatbot | `client_credentials` |

The `device_code` entry is a short form. The guide's decision matrix and its polling code write it in full as `urn:ietf:params:oauth:grant-type:device_code`.